**Worked example: checking the `hello` profile, then checking the host**

The `openshell-policy` quickstart in anthropics/claude-quickstarts ships a demo profile named `hello`. Its ceiling, `policy/profiles/hello/ceiling.yaml`, is the signed upper limit on network access for that profile, and it permits curl to read `example.com` and nothing more. Three rounds of checks answer three different questions about it.

**Does the code work?**

```sh
make dev
make test
```

`make dev` builds a `.venv` holding `agentpolicy` and generates the OpenShell gRPC client. The tests run without API access and without NVIDIA OpenShell.

**Do the policy files stay inside the ceiling?**

```sh
make keys
make check
```

`make keys` creates a demo copy of `policy/` under `state/demo`, trusts a local key there and signs every ceiling. `make check` verifies each signature and proves each profile's grants inside its ceiling. `agentpolicy` does the proving with `openshell-prover`, OpenShell's own solver. Because the solver reasons over the policy and the ceiling together, a pass applies to all requests the policy could allow, where a test suite covers only the cases someone thought to write.

**Does this machine enforce the result?**

```sh
make openshell-settings
make image
make enforce-check    # one throwaway sandbox, four requests, four "ok" lines
```

A passing proof has still only compared two files. The README describes `make enforce-check` as the single step that tests your host and not the quickstart's code. Its four requests are a read, a write, a call to another host and a call from another program, and it expects OpenShell's own decision on each. The README's example of a failing setup is an egress proxy that intercepts TLS. There OpenShell sees no requests, so limits on method and path are not enforced.